**Q: Memory store is attached to my Managed Agents session, but the agent can't read or write it. What should I check?**

Check whether the agent toolset was enabled when you created the agent. In Claude Managed Agents, a memory store (beta) is a persistent collection of text documents that gets mounted as a directory in the session's sandbox, and the agent works with it through the same file tools it uses for other files. Those reads and writes require the agent toolset. Attaching the store to the session is only one part of the setup: the toolset has to be turned on during agent creation for the agent to interact with the mounted directory.